**Q: I'm new to this. In the Claude Academy eval pipeline, which bit of code puts my test question into the prompt and gets Claude's answer?**

That job belongs to `run_prompt(test_case)`, a Python function from the course "Building with the Claude API". It inserts the test case's `task` value into the prompt template with an f-string, adds the prompt to a fresh message list, sends it to Claude and returns the output:

```python
def run_prompt(test_case):
    prompt = f"""
Please solve the following task:

{test_case["task"]}
"""
    messages = []
    add_user_message(messages, prompt)
    output = chat(messages)
    return output
```

`add_user_message` and `chat` are the course's own helper functions: the first adds the prompt as a user message and the second gets Claude's response. Because this template has no formatting instructions, the replies will likely be more verbose than you need.